Service instrumentation should act as "Claude's eyes and ears," Sachin Malhotra recommends in his September 14, 2026 article on scaling Anthropic's test impact analysis service. He says instrumentation allows Claude to hill-climb, meaning improve step by step, and to fix problems incrementally much better and faster than the engineers could manually. He singles out one check in particular: ensuring that the number of CI jobs coming in equals the number going out.